**Q: I already let my terminal app read Documents on my Mac, so why does a Claude Code background session get `Operation not permitted` there?**

Your terminal's permission doesn't cover it. On macOS, the host for Claude Code background sessions (the ones you manage in agent view, a research preview) is its own process, and it requests access to protected folders separately from the terminal.

When a background session reports `Operation not permitted` while reading `~/Desktop`, `~/Documents`, `~/Downloads`, or another protected location, open System Settings and grant access under Privacy & Security > Files and Folders. Enabling Full Disk Access for the entry also works. Look for an entry called Claude Code, or one named after the `claude` binary's path or file name.